A grant-discovery startup wants to predict whether an early "get a second opinion" message will help or hurt its agent, which reads many funder pages before forming a plan.

The agent relies on the advisor tool (beta, `advisor-tool-2026-03-01`), in which a fast executor model consults a stronger advisor model, and the message is a nudge to make that call. Anthropic's tests of a nudge at turn 2 came out differently by workload. Where the first advisor call normally arrived at turn 7 or later, the nudge correlated with task performance 3 to 4 percentage points lower. On a browse workload whose baseline call rate was 86 percent, advisor use went up and task performance did not suffer.

The startup therefore logs its own first-call turn before deciding. If its executor reliably begins calling at turn 7, the loop's `NUDGE_TURN` constant should be set above 7 rather than left at the default of 2.